**Refusing to guess**

Fatima coordinates warehouse shipments, and her skill includes a script that exports order lists. She once made it forgiving: given a format name it doesn't recognize, it picks whichever seems closest. An agent passed an unclear value, the script guessed, and the wrong kind of file came out with no warning.

Scripts in Agent Skills should apply input constraints. They reject ambiguous input with a clear error rather than guessing, and they use enums and closed sets (fixed lists of permitted values) where possible.

For Fatima, that means limiting the option to a defined list and stopping on anything else:

```
Error: --format must be one of: json, csv, table.
       Received: "xml"
```

The agent reads stdout and stderr to decide its next step, so the explicit rejection shows it which values are accepted.